**Q: A customer says Claude gave them a strange answer yesterday. Can I pull up what we sent and what came back from our OpenTelemetry trace?**

You can if the request was traced in Full content mode, the content mode that adds model prompts and responses to spans. A span is one step in a trace. Open the Messages API request's `anthropic.messages.create` server span, which the Claude API emits, and read three attributes:

- `gen_ai.system_instructions` has the system prompt.
- `gen_ai.input.messages` has the messages in the request.
- `gen_ai.output.messages` has the response.

The default mode is Metadata only, which leaves prompts and responses out. Even with Full content, text over the span's content limit is shortened, so check whether `anthropic.content.truncated` is `true`.